**Incident write-up: new agent rejected on the Amazon Bedrock deployment**

*System.* A self-hosted Claude Managed Agents server with `inference.provider` set to `bedrock`, which sends model calls to Amazon Bedrock using the team's AWS credential.

*What happened.* A developer edited an agent to use a Claude model newer than the server's release. The save failed with `model is not supported`.

*What the team expected.* No configuration work. With `bedrock`, as with `anthropic` (the Claude API), the server normally locates a newer model in the provider's model list. The error on save meant that the server had not found it.

*First hypothesis: the list was unreadable.* On `bedrock`, the two things to examine for this cause are the list permissions and the `inference.list_models` setting. Both were in order. The `anthropic` version of this cause, a gateway named in `ANTHROPIC_BASE_URL` that might not serve the list, did not apply, because the server ignores that variable under `bedrock`.

*Second hypothesis: Bedrock listed the model under another ID.* The team compared the IDs of the model's inference profiles with the server's configured `model_id_prefix`. None of them started with the prefix. This is a known example of Bedrock listing a model under a different ID.

*Resolution.* The remedy for an ID mismatch is to map the model ID. The team added the mapping and restarted the servers, as a changed setting requires. The agent then saved.

*Added to the runbook.* For `model is not supported` on `bedrock`, check list access, then compare inference profile IDs with `model_id_prefix`.